**Q: I'm new to Claude for Teachers. Apart from the tiered tasks themselves, what does every differentiated ELA lesson have to contain?**

Rule R5 of the ELA reference in Anthropic's `k12-lesson-differentiation` skill, titled "Required pedagogical infrastructure," requires all four of these in every differentiated lesson:

1. **A formative check**, a concrete prompt during or at the end of the lesson that gauges readiness.
2. **An anchor activity**, a standard-aligned task for early finishers.
3. **Flexible-grouping language**, which ties tier assignments to the lesson's own evidence and keeps them revisable.
4. **Per-level misconception or common error notes**, listing typical errors for each tier.

The first two appear in both the teacher plan and the student materials. The grouping language and the error notes appear in the teacher plan.